**Reading tenant usage when some organizations are excluded**

An organization in a Claude for Government tenant can be excluded from tenant usage keys (beta) by its own **Config** page, for example by saving **Tenant usage keys** as off. An administrator who needs all organizations selects **Must use this value** for that setting on the tenant Config page and saves. A script that can do without the excluded ones sends `allow_excluded_organizations=true` to the Analytics API, or lists the organizations it wants in `organization_ids[]`, which omits unnamed ones with no error. Otherwise, a request covering excluded organizations returns status 400 with `organization_excluded` or `all_organizations_excluded`.